A platform engineer named Rafael has already set Claude Code's login and provider rules for his clinical research organization. Next he wants to limit which sites are reachable and protect credentials, without writing everything from scratch. The organization is preparing for the HIPAA configuration, the Claude Enterprise setting for organizations that handle protected health information under a Business Associate Agreement with Anthropic.

Anthropic publishes a fuller example of `managed-settings.json`, the file of managed settings that an organization deploys to computers. It is named `settings-hipaa.json` and comes with `README-hipaa.md`. Both are in the settings examples at:

```
https://github.com/anthropics/claude-code/tree/main/examples/settings
```

The example includes sandboxing, a network allowlist, credential protections, and local data retention. Rafael's organization remains responsible for deciding what its environment needs and for confirming that its configuration meets those needs.